A soap maker who runs her business alone wants one helper for the whole Pinterest routine: drafting, planning, posting, tidying and checking the numbers. She insists that descriptions stick to what is true about her products.

The MakeBox for Pinterest plugin for Claude includes makebox-pinterest-manager, which its listing describes as a Pinterest content manager for the user's own accounts. Its duties span that routine. It writes Pins from real facts, plans calendars, publishes and schedules each approved Pin, organizes boards and reads analytics. Two conditions in that description matter to the soap maker. The manager is meant for her own accounts, and the Pins it publishes or schedules are those she has approved. She provides the real details of her soaps, and the Pins are written from those details.